**Reference: The Tools of Bigdata.com in the Claude Marketplace**

Bigdata.com, a financial research listing in the Claude marketplace, names 24 tools. Twenty-one begin with the prefix `bigdata_` and three do not. Grouped by name, they fall into the families below.

*Tearsheets (summary sheets on one subject), six tools.* Each name identifies its subject: `bigdata_company_tearsheet`, `bigdata_country_tearsheet`, `bigdata_etf_tearsheet`, `bigdata_market_tearsheet`, `bigdata_portfolio_tearsheet` and `bigdata_sentiment_tearsheet`.

*Watchlists, five tools.* Four follow a verb-first pattern: `bigdata_create_watchlist`, `bigdata_get_watchlist`, `bigdata_edit_watchlist` and `bigdata_delete_watchlist`. The fifth puts the noun first and is spelled `bigdata_watchlist_search`.

*Search, screening and calendar, three tools.* These are `bigdata_search`, `bigdata_screen_companies` and `bigdata_events_calendar`.

*Entities and securities, three tools.* This family holds the names without the prefix: `find_entities`, `find_securities` and `get_securities`.

*Documents, three tools.* The listing gives `bigdata_upload_document`, `bigdata_list_documents` and `bigdata_fetch_document`. The upload and fetch tools use the singular "document," while the list tool uses the plural.

*Tags, connectors and help, four tools.* The remaining names are `bigdata_list_tags`, `bigdata_list_connectors`, `bigdata_help` and `bigdata_mcp_instructions`.

Two of the names end in "search" and are easy to confuse. `bigdata_search` belongs with the screening and calendar tools, and `bigdata_watchlist_search` belongs with the watchlist family.